**SSH and Remote Control under Remote compute**

**SSH** and **Remote Control** are the two **Remote compute** settings that a Team or Enterprise Owner finds in **Organization settings > Claude Science**. An Owner can allow **SSH** while **Remote Control** stays off, or turn both off to keep Claude Science away from servers and clusters. A block on SSH works only with Claude desktop app version 18.57950.2 or later. The **SSH** setting applies to the standalone Claude Science app as well.